**Can I manage my Anthropic organization's RBAC groups with Terraform, or is that a manual job?**

You can manage them as code. The Anthropic Terraform provider includes a resource called `anthropic_rbac_group`, which represents an RBAC Group in your configuration. The provider as a whole manages an Anthropic organization and Claude Managed Agents resources.

Its only official source address is `anthropics/anthropic`, and `terraform init` installs it from the Terraform Registry for any configuration that uses `source = "anthropics/anthropic"`. The provider is in public beta, so Anthropic warns that there may be breaking changes that require updates to your configuration as development continues.